# Worked example: an MCP client introduces itself in `server/discover`

A client on Model Context Protocol version 2026-07-28 wants to learn a server's supported versions and capabilities, so it sends `server/discover`. The client handles elicitation from the server in form mode and URL mode, and it supports the MCP Apps (UI) extension.

**Step 1: pick the capabilities.** `ClientCapabilities` defines `experimental`, `roots`, `sampling`, `elicitation` and `extensions`. All five are optional, and a client may define further capabilities because the set is not closed. This client needs two of them.

**Step 2: spell out elicitation.** An empty `"elicitation": {}` would implicitly mean form mode only, so both `form` and `url` must be listed.

**Step 3: declare MCP Apps.** The extension key is `io.modelcontextprotocol/ui`, with the MIME type in its settings.

```json
{
  "jsonrpc": "2.0",
  "id": "discover-1",
  "method": "server/discover",
  "params": {
    "_meta": {
      "io.modelcontextprotocol/protocolVersion": "2026-07-28",
      "io.modelcontextprotocol/clientInfo": {
        "name": "ExampleClient",
        "version": "1.0.0"
      },
      "io.modelcontextprotocol/clientCapabilities": {
        "elicitation": { "form": {}, "url": {} },
        "extensions": {
          "io.modelcontextprotocol/ui": {
            "mimeTypes": ["text/html;profile=mcp-app"]
          }
        }
      }
    }
  }
}
```

**Step 4: consider a fuller self-description.** The request identifies the client by `name` and `version`. Those are the two required strings of the `Implementation` interface, which describes an MCP implementation and also allows `icons`, `title`, `description` and `websiteUrl`. In `description`, a client might state its intended use case in human-readable words, whereas a server might describe the resources or tools it provides. A richer `Implementation` object looks like this:

```json
{
  "name": "ExampleClient",
  "version": "1.0.0",
  "description": "Desktop assistant for travel planning",
  "websiteUrl": "https://example.com"
}
```